`user.message` is the event that asks a Claude Managed Agents (beta) agent for the dynamic workflow behind a finished run. It is sent once the work is done and no run is open, and it costs a paid turn. With the Python SDK:

```python
client.beta.sessions.events.send(
    session.id,
    events=[{"type": "user.message", "content": [{
        "type": "text",
        "text": "Print the workflow that you started the run with, word for word, in one code block. Do not start another run.",
    }]}],
)
```

The call is a one-off diagnostic step, and it belongs in application code only when the application's owner wants it there.